Ravi dislikes the introductory sentence Claude writes before its JSON and wants to start the answer for it. This is prefill: ending the request with a partial assistant message. The Claude Cookbook recipe "Prompting Claude for JSON mode" (March 3, 2024) demonstrates it in Python:

```python
import json
from anthropic import Anthropic

client = Anthropic()
message = client.messages.create(
    model="claude-haiku-4-5",
    max_tokens=1024,
    messages=[
        {"role": "user", "content": "Give me a JSON dict with names of famous athletes & their sports."},
        {"role": "assistant", "content": "Here is the JSON requested:\n{"},
    ],
).content[0].text
output_json = json.loads("{" + message[: message.rfind("}") + 1])
```

The prefilled brace is added back before parsing. Two limits apply. Claude loses the chance to do chain-of-thought reasoning before the JSON starts. Also, only the legacy Claude Haiku 4.5 accepts prefill; Claude Opus 5.5, Claude Sonnet 5.5, Claude Fable 5.1 and Claude Haiku 5.5 return a 400 when a request ends with an assistant message.